Client-side fallback, the beta middleware in the Claude SDKs that retries refused Messages API requests on your listed fallback models, is incompatible with Resumable Messages. The restriction has two parts. The middleware can't run together with `resumption` turned on, and it can't run together with the automatic resume that the SDK helpers provide.